**We may move our Claude workload from Amazon Bedrock to Microsoft Foundry. Does thinking stay stable there?**

Yes. Thinking, configured through the `thinking` request field, has stable status on both. The full set of platforms where it is stable:

- Claude API
- Amazon Bedrock
- Amazon Bedrock (bedrock-runtime)
- Claude Platform on AWS
- Claude Models on Google Cloud (Anthropic managed)
- Claude Models on Google Cloud (Google managed)
- Microsoft Foundry

The feature is also eligible for zero data retention (ZDR), with the caveat that restrictions apply to Covered Models. A few options within thinking remain in beta: `block_binding`, and the `display` values `"updates"` and `"titles"`, each require their own beta.